To keep a grant-application drafting agent going all afternoon, a nonprofit's developer wrote a script that counts messages and trims old ones. The script is fiddly, and exact details such as the funder's word limits sometimes vanish with the trimmed text.

For a long-running agent, consider pairing compaction with the Claude memory tool. Compaction automatically summarizes the whole conversation on the server as it nears the context window limit, so the active context stays small with no client-side bookkeeping, and the trimming script becomes unnecessary. The memory tool preserves information that must survive summarization, in files under `/memories` that the application stores. Claude could save the limits like this:

```json
{
  "command": "create",
  "path": "/memories/funder_rules.txt",
  "file_text": "Narrative: 2,000 words max\nBudget notes: 500 words max\n"
}
```

The file remains readable after the earlier turns have been summarized.